Root rules that omit the `if` key and together cover every path keep a Claude Approvals policy out of its edge cases: changed files that no rule covers, failures with a title such as **No rule applies to "src/app.go"**, and files that move between covered and uncovered paths. The first rule of the starter policy in `.claude/approvals.yml` is written this way:

```yaml
rules:
  - purpose: "A change takes two people. When Claude's review passes, one is enough and Claude approves."
    paths: ["**"]
    verdict: { claude: comments, seats: 2 }
    override:
      - { if: "claude/code_review = pass", verdict: { claude: approves, seats: 1 } }
```